A C# application calling the Claude API can keep its settings in the environment, write them in code, or split them between the two. For settings in code, the developer assigns properties at construction, as in `AnthropicClient client = new() { ApiKey = "my-anthropic-api-key" };`. For settings in environment variables, the bare `AnthropicClient client = new();` picks them up. Both styles, and any combination, are supported by `AnthropicClient` in the Anthropic C# SDK.